**The Claude Code Review check run doesn't appear**

**Claude Code Review** is the check run that Code Review for Claude Code (Team and Enterprise plans) shows on a GitHub pull request (PR). If none appears after opening a PR, confirm that the repository is listed and enabled in admin settings. Check the review trigger, because Manual requires commenting "@claude review". Make sure the PR isn't a draft, since Code Review doesn't run on drafts. Finally, verify that the Claude GitHub App still has access to the repository.